When a sandboxed command opens connections during a Claude Code auto mode session, those connections don't each trigger a new model review. Claude Code compares them with the hosts already approved for that command. The approval happened earlier, in one pass: the auto mode classifier, which evaluates actions on the user's behalf, looked at the command alongside the hosts it named and judged both at once.